Taking Claude Opus 5.5 alone at `medium` effort as the baseline (mean F1 0.827, $200 USD per run), Claude Fable 5.2 alone came out ahead at both ends of its tested effort range on Anthropic's internal defect-search benchmark. At `low` it led by 3.9 points (95% interval 2.4 to 5.3) for 1.8 times the cost. At `high` it led by 8.2 points (6.8 to 9.6) for 2.8 times the cost. The runs used Claude Managed Agents, and Claude Fable 5.2's were made before its release.